An engineer at a game studio wants to run build-triage agents on the studio's own servers, with each agent getting its own OAuth access token for an internal bug tracker exposed over MCP. She has read that Claude Platform supports this, but she doesn't know how her studio gets the product in the first place.

What she needs is self-hosted Claude Managed Agents, together with its beta workload authorization grants, which let the server obtain an access token for each agent. Access to self-hosted Claude Managed Agents is requested through the studio's Anthropic account team, so contacting that team is her first step.

One check comes before the request. If she belongs to a Claude Console organization that already has access, she signs in to the Claude Console at https://platform.claude.com and switches to that organization.